Picture a company whose business units are child organizations under one Claude parent organization, with Centralized Management in place. Its finance lead asks for all of their usage and cost in a single report. The Usage and Cost Analytics API, which is in beta, can return that combined view. The call needs an API key that was created on the parent organization itself and that carries the scope named `read:analytics`.